**I list the pages to check in my outcome description rather than in a chat message. Will the agent be able to open them?**

Yes. For `web_fetch` in Claude Managed Agents (beta), which opens only URLs that have already appeared in the session, the description of a `user.define_outcome` event is an accepted place. So is the text of a user message, and that includes end-user text you relay. The scheme isn't strictly needed: something written as `example.com/docs`, with no `https://`, can count. What may fail is a link that shows words in place of its address, such as one labeled "Contact support," because `web_fetch` can't always open those. Domain restrictions on the tool apply on top of this rule.